Any one of three people can present a Model Context Protocol (MCP) proposal, called a SEP, at its formal review meeting: its author, its working group lead, or the Core Maintainer who sponsors it. That person walks through the proposal itself, the questions still unresolved, and whatever feedback implementation has produced. A voting period of 7 calendar days comes next, started by the SEP's sponsor after the presentation. This is the acceptance vote.